Devon was filling in a long supplier registration form in the web browser inside Claude Desktop when the tab turned completely white. He couldn't tell whether the page was still loading, and he started keeping his answers in a separate note in case they vanished again.

Claude Desktop v20.10192.0, released on 2026-12-29, improved how the built-in browser handled pages that crash. More tabs said that they had crashed instead of staying white. After such a message, pressing Reload brought back what the user had typed in many forms. On that version, Devon's first step when a tab reports a crash is Reload. The release promised more tabs and many forms, not all of them, so he should look over the fields once the page returns.